An operations engineer at a recruiting firm has written a small server that receives event notifications from Zoom. Before acting on them, she wants to validate the events. Sample projects she has read use two different names for the secret involved, and she is not sure where to get it.

Both names appear on one row of the Zoom plugin's environment variables hub, a reference table in the anthropics/knowledge-work-plugins repository. The row lists `ZOOM_WEBHOOK_SECRET` / `WEBHOOK_SECRET_TOKEN` as the keys used for Zoom webhooks and event validation, with a single location for the value.

That location is Zoom Marketplace -> Event Subscriptions -> Secret Token. The engineer copies the token from there into her `.env` file, for example:

```
ZOOM_WEBHOOK_SECRET=
```

Webhook-specific details are maintained separately, in the `references/environment-variables.md` file of the plugin's `webhooks` skill.